Test a Telemetry Destination, a beta Organization endpoint of the Claude API, sends a test span to one of the organization's OpenTelemetry destinations. Callers should wait 10 seconds between tests of one destination. A request that arrives before that interval has passed may be answered with status 429.

```
POST /v1/organizations/telemetry_destinations/{destination_id}/test
```